**Reference table: which TTL combinations a Claude API request allows**

Claude API prompt caching has two lifetimes, or TTLs: 5 minutes by default, and one hour with `ttl: "1h"`. A TTL can be set on an explicit marker (`cache_control` on a content block) or on the top-level `cache_control` field, which turns on automatic caching where the model and platform support it. Both kinds can appear together.

| Request contents | Outcome |
|---|---|
| Top-level field, with explicit markers in all 4 breakpoint slots | 400 |
| Top-level field, with a last-block marker of a different TTL | 400 |
| Top-level field, with a last-block marker of the same TTL | Automatic caching is a no-op |
| 1-hour marker on the system prefix, 5-minute automatic tail | Allowed |
| 1-hour marker on the system prefix, 1-hour automatic tail | Allowed |
| 5-minute marker on the system prefix, 1-hour automatic tail | Breaks the ordering rule |

The ordering rule says that longer-lived entries come first, so any 1-hour entry must precede all 5-minute entries. Assigning one hour to one block and five minutes to another is a per-block choice, and it calls for explicit markers.

The last row is easy to produce by accident. An agent loop with a system-prefix marker and an automatic tail has two places to set a TTL, and each falls back to 5 minutes independently. Adding `ttl: "1h"` only at the top level leaves a 5-minute marker ahead of a 1-hour entry. The correct JSON sets both:

```json
{
  "cache_control": {"type": "ephemeral", "ttl": "1h"},
  "system": [
    {"type": "text", "text": "<static prefix>", "cache_control": {"type": "ephemeral", "ttl": "1h"}}
  ]
}
```